A chief revenue officer is skeptical that letting an automated chat handle prospects first produces better leads for human sellers, and he asks for numbers from a company that tried it. Carl Johnson, a sales development leader at Anthropic, reported some on September 30, 2026. Anthropic's buying agent, built on Claude Managed Agents (beta), was holding thousands of conversations a day, around the clock. The customers it escalated to the sales team turned into opportunities more than twice as often as leads from the old Contact Sales form, and they closed about five days faster. Johnson wrote that these escalated customers arrive educated and more ready to make purchase decisions. The figures are Anthropic's own account of its inbound sales, compared against its previous form-based process.